Desktop chat history survives a move between organizations in Claude for Government. A tenant administrator who changes routing rules, and thereby relocates a member to another organization, doesn't alter that member's past desktop conversations. The reason is where those conversations are kept: the Claude desktop app saves them on the individual's own device.